The only quality measure for a small internet provider's support bot is a thumbs-down count. When the number rises, the developer cannot tell whether the bot explained plans badly, looked up the wrong outage, or failed to schedule a technician.

The cause is treating support chat as one job. Anthropic's customer support agent guide describes it as a collection of different tasks wrapped up in a single customer interaction, ranging from question answering to information retrieval to taking action on requests. Its advice for building with Claude is to break the ideal customer interaction into every task that Claude should be able to perform, before building starts. Doing so ensures that Claude can be prompted and evaluated for each task.

Here the list might read: answer plan questions, retrieve outage status, book technician visits. Each entry gets its own instructions and its own evaluation.